How much will quicker replies add to the bill? A language-practice app that chats with learners in real time uses about 3 million input tokens and 1 million output tokens a week, and it is leaving Claude Opus 5.

The quicker option is fast mode (`speed: "fast"`), which has its own prices. In fast mode, Claude Fable 5.2 costs $16 USD per million input tokens and $80 USD per million output tokens. Claude Opus 5 in fast mode costs $10 USD and $50 USD.

At the app's volume, that is $48 + $80 = $128 on Claude Fable 5.2, against $30 + $50 = $80 on Claude Opus 5. Without fast mode, Claude Fable 5.2 costs $8 and $40, half the fast rates. On the Claude API, fast mode for Claude Mythos 5.2 costs the same as fast mode for Claude Fable 5.2.